# Worked example: two turns of a coding agent on a Claude message thread

A coding agent built on `claude-opus-5-5` resends its entire history to the Claude API on every turn. To shrink those uploads, the developer adopts message threads, a feature that keeps the conversation on the server for a short time so that later requests carry only the new messages.

**Where the requests go.** No separate threads endpoint is involved. Both turns are Messages API calls to `/v1/messages`, and the `thread` parameter in the body marks them as part of a thread.

**What both requests need.** Each request carries the beta header `message-threads-2026-08-12`. A beta header is how Claude Platform opens up experimental features and new model capabilities that have not yet joined the standard API. Choosing another model would not remove this step, because message threads are in beta on every model that supports them, including `claude-opus-5-5`, `claude-sonnet-4-6` and `claude-haiku-4-5-20251001`.

**Turn 1.** The agent sends the full conversation, `system` and `tools` as usual, and adds this field:

```json
"thread": {"type": "create"}
```

The reply is an ordinary message. The API stores the conversation, with Claude's answer, under the response `id`.

**Turn 2.** The agent sends only the messages written since that reply, omits `system` and `tools`, and points to the earlier response:

```json
"thread": {"type": "continue", "previous_message_id": "<previous id>"}
```

Each response `id` can be continued once, so turn 3 uses the `id` returned by turn 2. A 404 with the code `thread_not_found` means that the API can no longer continue the thread, and the agent then sends the whole conversation in a new create request.